A solutions architect works for a client whose AI projects live on Microsoft's cloud platform. She likes running requests from a terminal and assumes that Anthropic's command-line tool won't work there.

The Anthropic CLI (`ant`) added Microsoft Foundry support in version 2.6.0, released 2026-11-04, so she needs that version or a later one on her machine. If she also uses Amazon Bedrock, one ordering matters: 2.15.0 (2026-12-01) gave Foundry settings precedence over `--bedrock-region`, and `ant auth status` shows which is in use.

Version 2.6.0 brought a second addition, an `ids` filter for listing workspaces. An administrator who used to list every workspace and pick out a few known ones in a script can filter the list by those IDs instead.